Olu maintains a nightly export of Workspace membership for a consultancy with several hundred staff. His script guesses where each batch should resume by counting rows, and the guesses don't map to anything the API accepts.

The response already says where to resume. In the Claude API's List Workspace Members endpoint, one of the beta organization endpoints, the `last_id` field holds the final ID in the `data` list of members. That value can be supplied as the `after_id` query parameter to retrieve the next page. Olu saves it as `LAST_ID` after each response and sends:

```bash
curl "https://api.anthropic.com/v1/organizations/workspaces/$WORKSPACE_ID/members?after_id=$LAST_ID" \
    -H 'anthropic-version: 2026-10-21' \
    -H "Authorization: Bearer $ANTHROPIC_API_KEY"
```

Since `last_id` is either a string or null, his script handles the null case. It requests another page only while `has_more` is true.